**Q: The Lens Studio extension for Claude asked me for permission the first time I used it. I assume I'll be approving that every session?**

You won't. The authentication permission prompt appears when you first use the Lens Studio extension, and you should accept it then. The extension's Claude marketplace listing says, "You won't need to do this again in subsequent sessions." What does carry over is the need to have Lens Studio open, since the extension requires an active Lens Studio session to connect properly. The listing also tells you to launch Lens Studio 5.15 or later before installing the extension.